**`mcpScheduledTaskApprovalLifetimeDays` and "Allow for 30 days"**

`mcpScheduledTaskApprovalLifetimeDays` sets the number of days for the "Allow for 30 days" option, and a value of `0` turns the option off. Claude Desktop v5.1231.0 (2026-11-10) added that option for third-party (3P) deployments, on the prompt shown before a scheduled Cowork task deletes files in one of its own folders. Once the option is chosen, later runs can delete in that folder without asking.